**Is server-side fallback a general failover mechanism?**

*I'm used to gateways that move to a backup model on any failure, and I'd like to drop our retry wrapper around the Claude API.*

Keep the wrapper. Server-side fallback, a beta enabled with `server-side-fallback-2026-07-01`, has exactly one trigger: a refusal from a safety classifier. The models in `fallbacks` exist to take over refused requests.

A rate limit error is not a refusal, and neither is an overload error. When either one comes back, no fallback was triggered by it, and retrying the request is up to your client. Your retry wrapper covers those errors, while `fallbacks` covers classifier refusals.